The legal-clinic cold-start-interview skill in Anthropic's claude-for-legal repository is addressed to one audience, the supervising professor of a law school clinic. Its text says: "Students don't run this — they run `/ramp`." The `/ramp` command is how students onboard. If the person who starts the setup interview turns out not to be the supervising attorney, the skill tells Claude to stop and redirect them.